**Q: So after Claude Code 2.1.275, my scheduled routines can do anything to my artifacts without asking?**

No, the change is narrower than that. Claude Code 2.1.275 changed scheduled routine runs and Run now routine runs so that they can do two things without asking: save data to an artifact, and republish that artifact's page. Both apply only to an artifact you can edit.

Three cases still ask: public artifacts, first publishes and deletes. A routine that republishes an existing, non-public artifact you can edit proceeds on its own, while one that publishes a page for the first time or deletes an artifact still needs your answer.